A data analyst at a bike-rental company is asked to count how long the booking agent's conversations run, and she needs to know how they're laid out in the database. The app saves them with `PostgresSessionStore`, the reference Postgres adapter for the Claude Agent SDK for TypeScript, which keeps one row per transcript entry:

```sql
CREATE TABLE claude_session_entries (
  id          BIGSERIAL PRIMARY KEY,
  project_key TEXT NOT NULL,
  session_id  TEXT NOT NULL,
  subpath     TEXT,               -- NULL = main transcript
  entry       JSONB NOT NULL,
  created_at  TIMESTAMPTZ NOT NULL DEFAULT NOW()
);
CREATE INDEX claude_session_entries_key_idx
  ON claude_session_entries (project_key, session_id, subpath, id);
```

The `id` column orders entries within a `(project_key, session_id, subpath)` key, and the index covers those three columns plus `id`. A NULL `subpath` marks the main transcript, so she filters on that to count only its entries. The table grows without bound and needs a retention job (`DELETE WHERE created_at < ...`). The adapter is reference code, not maintained as production code.